**Validation of `max_list_cost`**

`max_list_cost` holds the cap inside a Claude Managed Agents (beta) `budget` object. Its `amount` has to be a whole number of US cents above zero, and its `currency` has to be `USD`. A 400 error results from a decimal value such as `"25.00"`, from zero or a negative number, or from any other currency. This valid example caps spend at $5, since the amount is in cents:

```json
{"type": "limit", "max_list_cost": {"amount": "500", "currency": "USD"}}
```